The status check that follows removal of an Enterprise Frontier Safeguards (EFS) eligibility mark on Claude Platform reads `programs.efs` (`Programs.Efs` in C# and Go) from the customer's user profile and has a 10-minute threshold. A value remaining past that time means some EFS features might still be in effect, and the platform should contact its Anthropic account team. There is one known reason for a value to persist or return: Anthropic also approved the customer's own application, and removing the platform's mark doesn't end that approval.